Custom roles on the Claude Enterprise plan work alongside groups, and the typical setup has three steps. First, create the custom roles, which are sets of permissions. Second, assign those roles to groups. Third, set each member's role to "Custom." After the third step, the member's access is governed entirely by the custom roles assigned to the groups the member belongs to.